Averages in an eval report for a Claude app can cover fewer rows than the runner wrote. One cause is output that stopped at the `max_tokens` cap. The `/claude-api build-eval` report tallies those rows and drops them from the means, so an incomplete answer does not pull the score down as if it were incorrect. The runner signals the condition per row in `results.jsonl` by setting the `status` field to `truncated`; otherwise the field reads `ok`.